# Design note: what `max_uses` bounds in Claude's web fetch tool

An agent built on the Claude Messages API can cap how often the web fetch tool retrieves pages or PDFs by setting `max_uses`:

```json
{"type": "web_fetch_20260318", "name": "web_fetch", "max_uses": 10}
```

**Unit of counting.** The parameter counts fetches per turn. Omitting it leaves fetching uncapped, since no default exists. A failed fetch uses up the allowance just as a successful one does: with a value of 10, three failures leave seven.

**Turn boundaries.** One turn may consist of several requests. Two kinds of request extend the current turn: one that resumes after a `pause_turn` stop, and one whose final message holds nothing but `tool_result` blocks. Suppose Claude fetches six pages directly, calls a client tool, and the application returns only the tool result. Four fetches remain for that follow-up request.

**First exception: dynamic filtering.** This feature, in `web_fetch_20260209` and later on Claude 4.6 and later models and Claude Mythos Preview, has Claude filter fetched content with code. Fetches run from code execution this way in earlier requests of the turn are not carried forward into the count.

**Second exception: Resumable Messages (beta).** Resuming with a resumption token changes the unit from the turn to the request. Each request is limited separately, so the turn's total can pass `max_uses`.

**Failure shapes to handle.** Going over the limit surfaces differently depending on the caller:

- A direct call yields a `web_fetch_tool_result` error whose code is `max_uses_exceeded`.
- A call from code execution makes the code execution run finish with an error.